**Q: How much do you actually get if Anthropic approves you for its AI safety researcher credits? Could a bigger project get more?**

A successful application to Anthropic's External Researcher Access Program results in $1000 in API credits, which Anthropic applies to the account. A larger amount is possible but uncommon: Anthropic may approve a higher quantity of credit in rare special cases, so plan your experiments around the $1000 figure. The credits are free, they cover API use of Anthropic's standard model suite, and they don't apply to the Claude web app or give access to nonpublic models.